An inline visual explanation from Claude, meaning a diagram or interactive view built within a chat answer, requires nothing to be uploaded. The prompt supplies all the context. Saying what you already know shows Claude where it shouldn't begin, and naming the point that isn't clicking gives Claude the thing to build the visual around.